Claude's reply says the marathon results spreadsheet is ready, but the race-timing app shows no download link. The Java developer has been scanning the reply text for a file name, with no luck.

In a non-beta response from `client.messages()`, the Anthropic Java SDK exposes generated files inside the code execution result blocks. For each content block, the path has three steps:

1. `block.bashCodeExecutionToolResult()` gives the tool result, called `r` below.
2. `r.content().bashCodeExecutionResultBlock()` gives the result block.
3. `.content()` on that block gives the entries, and each entry has `.fileId()`.

The loop should also check `block.codeExecutionToolResult()`, and not only the bash variant.

When the spreadsheet is the output of Agent Skills, also a non-beta feature, the app fetches it by passing the id to the files service:

```java
client.files().download(fileId)
```